`decide()` and `escalate()` are the two custom tools used by the agent in "Gate, expense approver", an example in Anthropic's Claude Managed Agents cookbooks. The agent classifies each receipt against the expense policy in `policy.yaml` and picks one of them. It calls `decide()` when the receipt is a clear approval or a clear rejection. It calls `escalate()` for anything ambiguous. Approvals and rejections therefore share a single tool, and the second tool is reserved for unclear cases.